**Briefing: Organic Social Media in Windsor.ai for Local Business**

**Subject.** Alongside its Google Business Profile features, the Windsor.ai for Local Business plugin for Claude handles organic social accounts. Three platform skills and two action commands are summarized here.

**Facebook.** The `facebook-organic` skill works with Facebook Pages. Its insights for Pages and posts include views, reach, engagement, reactions, follows, and video and Reels plays. It also covers post comments, which can be answered, hidden or unhidden.

**Instagram.** Account and post insights come from the `instagram` skill, which also covers comments. Four post types can be published through it: image, carousel, Reel and story.

**LinkedIn.** For company pages, `linkedin-pages` tracks follower growth, page views, post impressions, clicks, reactions, comments, shares and engagement rate. Followers and visitors can be broken down by industry.

**Responding.** The `/comment-inbox` command collects what the account has left unanswered: comments on Instagram, TikTok, YouTube, the Facebook Page and the LinkedIn Page, and replies on Threads. Drafted replies accompany them, and the posting or hiding takes place after the user approves.

**Publishing.** With `/publish-post`, a single drafted post goes to one destination or is cross-posted to several. The available destinations are Instagram, Facebook Pages, LinkedIn Pages, Threads, TikTok, YouTube and Google Business Profile. The user approves every version before publication.

**Point to note.** Google Business Profile is a destination for `/publish-post`, but it is not among the platforms listed for `/comment-inbox`.